The day record in `morning-plant-pulse`, the overnight production-report skill of the Claude for Manufacturing plugin, is a stored entry for one production day at one site. Claude builds it with every field, following the contract in `shared/contracts/pulse-day-record.md`, and keys it `<site>_<YYYY-MM-DD>`. When an export is missing, the record is marked `data_complete: false` and the gap is named. The metrics of such a record are null, never zero.